A plugin can keep updating in Claude Code even though its marketplace is held at one commit. This happens when the plugin's entry in `marketplace.json` has a remote source of its own. Putting a commit SHA in the marketplace source's `ref`, which needs Claude Code v2.1.324 or newer, doesn't freeze such an entry. To hold that plugin still as well, pin the entry itself, for example by setting `sha` on its `github`, `url`, or `git-subdir` plugin source.